Where an application's security boundary lies, which actions need approval and how the interface presents things are all unknown to Claude when it runs as an agent on the Claude API. Claude's part is to emit tool calls. Handling them falls to code on the developer's side, whose options depend on how those calls are shaped. That code is called the harness.